**One required string and nothing else: the smallest useful response schema**

A travel app asks Claude where a landmark stands and wants back an object containing just `city`. On the Claude Messages API, the app describes that object as a schema of type `object`, lists `city` in `required`, and sets `additionalProperties` to `false`. The schema then goes into the structured outputs setting:

```json
{"output_config": {"format": {"type": "json_schema", "schema": {"type": "object", "properties": {"city": {"type": "string"}}, "required": ["city"], "additionalProperties": false}}}}
```

The app's parser needs one guard. Unless the response ended with `stop_reason` set to `end_turn`, the JSON might be cut short or not be there.